**Q: What does a reasonable host allowlist look like for the Anthropic TypeScript SDK browser toolset? Can I ship it as is?**

This example `urlPolicy` for `browser_toolset_20260801` is a starting point, not a production policy:

```ts
import { ToolError, type BetaURLPolicy } from '@anthropic-ai/sdk/helpers/beta/toolsets';

export function examplePolicy(allowedHosts: string[]): BetaURLPolicy {
  const hosts = allowedHosts.map((entry) => entry.trim().toLowerCase().replace(/\.$/, '')).filter(Boolean);
  return (_ctx, url) => {
    if (/[\s\x00-\x1f\x7f]/.test(url)) {
      throw new ToolError('blocked: the address contains whitespace or a control character');
    }
    const withScheme = /^[a-z][a-z0-9+.-]*:/i.test(url) ? url : `https://${url}`;
    const { protocol, hostname: host } = new URL(withScheme);
    const onAllowedHost = hosts.some((h) => host === h || host.endsWith('.' + h));
    if (!['http:', 'https:'].includes(protocol) || !onAllowedHost) {
      throw new ToolError(`blocked: ${url} is not on an allowed host`);
    }
  };
}
```

Whitespace and control characters are refused because a browser or a `trim()` drops them, so `' file:'` would otherwise pass. A missing scheme becomes `https://`, a parse error also refuses, and only `http:` or `https:` on allowed hosts or their subdomains passes. It reads a bare `localhost:3000` as a scheme and refuses it. A production policy must parse addresses the way a browser reads them and account for the many spellings of one host or IP address.